`hooks/hooks.json` is the JSON file that defines a plugin's hooks, according to the component schemas of Anthropic's create-cowork-plugin skill (anthropics/knowledge-work-plugins). Nine events are available. `PreToolUse` fires before a tool call executes and `PostToolUse` after a tool call completes. `Stop` fires when Claude finishes a response and `SubagentStop` when a subagent finishes. `SessionStart` and `SessionEnd` fire when a session begins and ends. `UserPromptSubmit` fires when the user sends a message, `PreCompact` before context compaction, and `Notification` when a notification fires.